**My subtasks aren't simple lookups; they involve weighing evidence. Is Haiku 5.5 still the right subagent model, and do I lose the speedup if I go bigger?**

Haiku 5.5 is a good fit for Claude API subagents that do simple lookups, such as checking whether a police report appears in a claim record, because it is fast. Subtasks that need greater judgment may call for a larger model. You should still expect a latency improvement in the same direction, since part of the gain comes from parallelism: subagent requests sent together run side by side, and the task waits only for the slowest one. That is an expectation and not a measurement, as the Claude Cookbook's latency demo (November 2026) tested Haiku 5.5 subagents under an Opus 5.5 orchestrator.